# Worked Example: Building a Workbook with openpyxl in xlsx-author

Anthropic's `xlsx-author` skill, found in the earnings-reviewer plugin of the financial-services repository on GitHub, produces Excel files on disk. Its method is to have Claude write a short Python script with the `openpyxl` library and run it with Bash. The skill gives this example:

```python
from openpyxl import Workbook
from openpyxl.styles import Font, PatternFill

wb = Workbook()
ws = wb.active; ws.title = "Inputs"
ws["B2"] = "Revenue"; ws["C2"] = 1_250_000_000
ws["C2"].font = Font(color="0000FF")           # blue = hardcoded input
calc = wb.create_sheet("DCF")
calc["C5"] = "=Inputs!C2*(1+Inputs!C3)"        # black = formula
wb.save("./out/model.xlsx")
```

`Workbook()` creates the workbook, and setting `ws.title` renames its active sheet "Inputs". Cell B2 holds the label "Revenue" and C2 holds the typed-in value 1,250,000,000. Since that value is a hardcoded input, meaning a number entered directly rather than calculated, `Font(color="0000FF")` colours it blue.

Next, `wb.create_sheet("DCF")` adds a calculation sheet. Its cell C5 receives a formula written as a string, `"=Inputs!C2*(1+Inputs!C3)"`, which the code comment marks as black. The last line saves the result to `./out/model.xlsx`.

Two of the skill's conventions show up in the script. The first is its colour scheme, which mirrors the `audit-xls` skill: blue for hardcoded inputs, black for formulas, and green for links to another sheet or file. The second is its ban on hardcodes in calculation cells. Every calculation cell has to be a formula and every input has to sit on an Inputs tab, which is why the revenue figure is on "Inputs" and the DCF cell refers to it instead of repeating the number.